**Where does brief-section-drafter send a non-lawyer who needs to find counsel?**

To the professional regulator's referral service, which the skill calls the fastest starting point for finding a licensed attorney, solicitor, barrister or other authorised legal professional. The skill, in the litigation-legal plugin of Anthropic's claude-for-legal repository, names the bodies by jurisdiction. In the US it is the state bar. In England & Wales it is the SRA or the Bar Standards Board. For Scotland, Northern Ireland, Ireland, Canada and Australia it is the Law Society. Elsewhere, it points to that jurisdiction's equivalent. This guidance is part of the message shown to non-lawyers before a brief is filed.